**What tool metadata puts an MCP App on Claude's Artifacts page**

To let people launch an MCP App from the Artifacts page in Claude, a remote connector's server has to declare both that a tool is an entry point and which view it opens. Developers verify this in the `tools/list` result. The entry point is the `{ "type": "global" }` item inside `_meta["openai/ui"].entrypoints`, and the view is the `ui://` resource named by `_meta.ui.resourceUri`. If either is missing, Claude doesn't list the app and shows no error.

```json
{
  "name": "open_studio",
  "title": "Example Studio",
  "description": "Open Example Studio.",
  "inputSchema": { "type": "object" },
  "_meta": {
    "ui": { "resourceUri": "ui://example/home" },
    "openai/ui": { "entrypoints": [{ "type": "global" }] }
  }
}
```